**I pipe input into Claude Code, and my skill has a `!` shell line that uses it as arguments. How does version 2.1.348 handle that?**

Claude Code 2.1.348 changed this for `claude -p` and for piped runs. When a `!` shell line in a skill or a command uses piped arguments, and those arguments go beyond one plain word, the line is left for Claude to run. A single plain word falls outside the change. For arguments that you trust, Claude Code's changelog advises a different route: pass them in the prompt instead of piping them in.